**Glossary: sizing terms for an eval of a Claude-powered app**

An *eval* for an application built on the Claude API has three parts: input examples, a way to run the app on each input, and a way to grade each output. The terms below come up when deciding how large it should be.

**Case (input).** One example that the app is run against. A first eval should hold between fifteen and a hundred cases. With fewer than fifteen, a single flaky case swings the score. Well past a hundred, the app's owner won't really read them all. The set can grow later.

**Rep.** One repetition of a case. Two reps means that every case is run twice.

**Noise floor.** The amount by which the score moves from chance alone. For a pass-rate metric it is roughly `1/sqrt(n·reps)`, where `n` is the number of cases. Adding cases lowers it, and so does adding reps. Twenty-five cases at two reps each give about ±14 points.

**Hill-climbing.** Changing the app over repeated rounds and using the eval's score to judge each change. The rounds cost money, so cases and reps are budgeted together before the first one. Otherwise a team may pay for several rounds and only then discover that the eval could never have shown the gain.

**Held-out slice.** A randomly chosen part of the inputs that is set aside. Fifty or more inputs with such a slice is one way to get enough resolution for hill-climbing. A smaller set with more reps is the other way.

**Stratified sample.** A subset drawn across the different kinds of case in a set. When a set is too large to read in full, the owner reads a stratified sample and programmatic checks cover the remaining cases.